**Call delays and script pauses: the triggers**

Call delays and script pauses are two controls that the server has in Claude Managed Agents sessions with async tools (beta). It can delay a script's call while other calls run or wait on you. It can also delay one while the agent responds, lists the thread's scripts, or ends one of those scripts. A pause has a different trigger: the server can pause scripts while the agent has a lot of unread output.